Updating a project's packages safely, step by step and with testing, is the job of one subagent template in Anthropic's claude-code-setup plugin; a subagent is a specialized Claude instance that works in parallel. Results from `npm outdated`, warnings from `npm audit`, or significant version gaps that leave a package a major version behind each prompt the recommendation. The template assigns sonnet as the model and Read, Write, Bash and Grep as the tools. The plugin's claude-automation-recommender skill names it dependency-updater.